**With Seasonal Planner for Etsy, do holiday tag changes have to go live the moment I make them? I assumed there was no way to set a date.**

You can set one. The Seasonal Planner for Etsy plugin in the Claude marketplace includes a skill called `schedule-season-change`, which schedules seasonal tag changes so they go to your Etsy listings on a day you choose. It is meant for a seller who wants holiday tags to go live later or on a specific date. The same skill manages the schedule afterward: it can show what is currently scheduled, and it can cancel it. If you line up Christmas tags for a certain day and then change your mind, `schedule-season-change` is also the skill that cancels the scheduled change.